Plan, region, and app all affect whether a person can show other people a page of the artifacts they made in Claude. Switching that page to public takes a Pro, Max, or Ultra plan, and some regions don't have the option. The page isn't available in Claude Mobile at all. The feature is the Claude profile, which, along with the public @name called a Claude username, is in beta on Ultra plans.